**Why an unmeasured mass is never written as zero**

In a trade study where lower weight scores better, an unmeasured variant recorded as `mass: 0` would look massless and beat every other candidate. To prevent this, Anthropic's claude-for-manufacturing plugin has uncomputed values left out entirely. Values that were computed, including mass, volume and bounding box, are written with their units in the form below. The rule applies to the `properties` object on each row of the variant manifest.

```yaml
properties:
  mass: { value: 0.412, uom: kg }
```